A coffee roaster's engineer is tidying the secrets left over from connecting an internal roast-profile server to claude.ai. Two tokens remain, and the plan is to keep both in case the containers need them.

Only one is still in use. In a Claude Enterprise MCP tunnel on Docker Compose, the connect token stays in `data/connect-token`, and the tunnel stack uses it to authenticate to Anthropic. The setup token has a different job: with the **Setup token** option, the setup component uses it to add its certificate authority (CA) to the tunnel through the tunnel certificate API, which is in beta. Neither the running install nor its certificate renewals need it afterward.

Have an Owner revoke the setup token as soon as setup passes. Until the token is revoked or expires, whoever holds it can add or revoke a CA on the tunnel.